Lena, a school district's purchasing officer, keeps sending IT screenshots of a failed Claude reply in her mailbox. The technician writes back that the picture doesn't show which model was called or what the server answered.

Claude for Outlook has a control for this. Next to the error, Lena selects Copy error details, or the copy icon, and pastes the result into a text editor. Three parts explain what failed:

* The `status` line shows the HTTP status.
* The `model` line shows the model ID that Outlook sent.
* The text under `Raw error` shows what the LLM gateway or cloud provider said.

Because Lena doesn't manage the connection, she sends that text to her IT team. They can then check whether the gateway or Microsoft Foundry resource serves the ID on the `model` line and allows her token to call it.